`gitlab_configuration_updated` (object name `GitlabConfigurationUpdated`) is the Claude Compliance API activity for an organization admin's update to a self-managed GitLab configuration. It is returned by `GET /v1/compliance/activities`. The activity has three previous/new field pairs: `previous_display_name` and `display_name`, `previous_is_active` and `is_active`, and `previous_port` and `port`. A pair is recorded only when that setting changed in the update.

```
GET /v1/compliance/activities?activity_types[]=gitlab_configuration_updated
```